**Briefing in questions and answers: Zoom Commerce API subscription operations**

*Where are these operations documented for Claude?* The partner-built Zoom plugin in the anthropics/knowledge-work-plugins repository carries a Zoom Commerce API reference, `commerce.md`, inside its rest-api skill. The file states that its methods and paths are generated from the official Zoom API Hub `paths` object, and that it is meant for endpoint discovery and inventory.

*How many operations does the Subscription tag hold?* It holds five. By operation ID, the identifier listed beside each endpoint, they are `getAllSubscriptions`, `getSubscriptionDetails`, `getSubscriptionVersions`, `getAllTrialSubscriptions` and `getTrialDetails`.

*Does the tag include POST or PATCH requests?* No, all five Subscription operations use GET. POST and PATCH requests appear under other tags in the same reference, such as `createOrder` (POST `/commerce/order`) under Order and `updateQuote` (PATCH `/commerce/quotes/{quoteReferenceId}`) under Quote.

*Which call shows how a subscription has changed?* That is `getSubscriptionVersions`, at `GET /commerce/subscriptions/{subscriptionNumber}/versions`. Its summary reads "Gets subscription changes/versions for a given subscription number."

*Which call fetches a single end customer's trial?* The operation is `getTrialDetails`, at `GET /commerce/trials/{trialReferenceId}`. It gets trial details for an end customer, found by their Zoom account number or by the trial ID.

*What should be checked before writing code?* Scope names are set per operation and are frequently granular, so `commerce.md` advises checking the API Hub operation page for the exact scopes. Requests go to the base URL `https://api.zoom.us/v2`.